Food-truck owners ask their scheduling assistant all sorts of things. Some questions need only the app's `pitch_bookings` function, some only a festival's web page, and some both. The developer plans three separate handlers.

A single handler is enough on the Claude API. Collect a `tool_result` for each client `tool_use` block, and if `stop_reason` is `tool_use` and results exist, send them back with the same `tools`. Written for turns that mix a server tool such as `web_fetch` (run by Anthropic) with client tools, this logic also fits unmixed turns. A client-only turn follows the same continuation path. A server-only turn needs no `tool_result` blocks, since its results are normally already in the response.

One case needs extra care: a server-only turn that comes back suspended, for example with `pause_turn`, is re-sent as-is. Requests that enable Resumable Messages (beta) continue `pause_turn` with the resumption token.